**Declining the security approval dialog in Claude Code**

The security approval dialog is the prompt Claude Code shows a developer before applying certain settings delivered by a Claude apps gateway managed policy, such as `hooks`, shell-execution settings like `apiKeyHelper`, and `env` variables that need approval. When the developer declines it, Claude Code does not apply the policy, and it exits that session.